**Q: I'm new to IT procurement and keep seeing "Claude Enterprise" mentioned. What do our employees actually get access to, and what's in it for the IT side?**

Claude Enterprise is Anthropic's offering for deploying Claude to a whole workforce. It gives every employee secure access to four things: Chat, Claude Cowork, Claude Code and the company's connectors. Connectors are the links that give Claude context from the tools a company already uses, such as Gmail, Google Drive and Slack. For the people running the deployment, Anthropic says Claude Enterprise supplies the admin controls, management and visibility that IT and security teams need. It differs from Claude Platform, Anthropic's other enterprise route, which is for building Claude into products through the Claude API.